`prefix_binding_mismatch` is the `reason` that the Claude API attaches to each thinking block it drops for failing the prefix check, the test of sent-back thinking against its conversation on models such as Claude Fable 5.1. These entries appear in the response's `input_transformations` when `prefix_mismatch_behavior` is `"drop_block"` (beta header `thinking-binding-controls-2026-08-01`), an option for production because the request still succeeds. Look at each entry's `path`: one that points into a turn kept after compaction shows that a validity condition was not met for that turn's thinking.